Much more rigorous documentation of workflows and edge cases improved the whole system at one home care AI company, by its CEO's account. The push came from noticing that once a model's underlying reasoning is strong, the instructions it is given quickly become the weakest link. That view belongs to Victor Hunt of Zingage, quoted in Anthropic's case study on the company's Claude-powered agent platform for home care agencies.